A maths tutor built a homework helper in Python with a calculator function. A pupil typed "What's 10 + 10 and what's 30 + 30?" and the program worked out only the first sum, because the tutor's code stopped after finding one request.

With the Claude API, a single response can ask for several tool calls. For this question Claude might return two separate tool use blocks, the structures that request a function call: one for 10 + 10 and one for 30 + 30. The code should gather all of them:

```python
tool_uses = [b for b in response.content if b.type == "tool_use"]
```

The tutor then runs the calculator once per block, using each block's `input` dictionary, and returns a tool result block for each. Every call has its own unique ID, which the matching result must repeat in `tool_use_id`.